A travel-booking app shows a "needs your input" badge when its agent asks permission for something. When the booking server itself popped a form asking for seat preferences, no badge appeared and the user never noticed.

That form is an MCP elicitation, a question an MCP server puts to the user. The Claude Agent SDK for TypeScript emits `session_state_changed` events when `CLAUDE_CODE_EMIT_SESSION_STATE_EVENTS=1` is set. Version 0.3.280 changed those events to report `requires_action` while an MCP elicitation waits on the user, as they do for permission prompts. A badge driven by `requires_action` covers both cases after the upgrade.

The same version changed headless sessions to cancel an MCP server's pending form question when the tool call that drew it ends. The developer should expect that such a form can no longer be answered once its tool call is over.